**Q: `source IP is not in this environment's allowed_source_cidrs allowlist` — which IP, and who can change it? This is during self-hosted Agent Proxy setup for Claude Code.**

`allowed_source_cidrs` is the environment's address list, which can limit the environment to the outbound addresses it names. The fix is to add the outbound address of the machine that was refused. That machine isn't always the proxy: it can be the Agent Proxy, an orchestrator, or a runner that registers directly, so work out which one made the request. The organization admin who set the address list can add the address, or you can contact your Anthropic account team to add it.